**Standard tier and high-resolution tier: Claude's image limits**

The standard tier and the high-resolution tier are the two resolution classes of Claude models, and each fixes how large an image may be when Claude processes it.

| Tier | Longest allowed side | Visual token budget |
|---|---|---|
| Standard | 1,568 px | 1,568 tokens |
| High-resolution | 2,576 px | 4,784 tokens |

A visual token corresponds to one 28×28 pixel patch. An image sent through the Claude API has to meet both numbers in its model's row, and Claude scales it down when it misses either one.